Remove Workspace From Service Account in the Claude API takes two path parameters, both strings. `service_account_id` is the ID of the service account, and `workspace_id` is the ID of the workspace. They fill the placeholders in this route:

```
DELETE /v1/organizations/service_accounts/{service_account_id}/workspaces/{workspace_id}
```

The endpoint also accepts an `anthropic-version` header, which is an optional string. Authentication is by OAuth access token with the `org:admin` scope.